# Decision guide: which Claude Code 2.1.83 control fits the situation

Each case below pairs a situation with the control that Claude Code 2.1.83 provides for it.

**The sandbox is enabled, and an unsandboxed run is worse than no run.** Use the `sandbox.failIfUnavailable` setting. If the sandbox cannot start, Claude Code exits with an error and does not continue without it.

**Several teams need to deploy policy independently.** Give each team its own fragment in `managed-settings.d/`, the drop-in directory that sits alongside `managed-settings.json`. Fragments are merged in alphabetical order.

**The `claude-cli://` protocol handler should not be registered.** Use `disableDeepLinkRegistration`, which prevents the registration.

**Streaming fails, and you must choose whether to fall back.** The non-streaming fallback is the request that Claude Code makes when streaming fails. This release made it less likely to be truncated by raising two limits:

| Limit | Before | In 2.1.83 |
|---|---|---|
| Token cap | 21k | 64k |
| Local timeout | 120s | 300s |

If you want no fallback, the `CLAUDE_CODE_DISABLE_NONSTREAMING_FALLBACK` environment variable disables it.

**You operate a website and want to admit Claude Code's fetches.** Look for `Claude-User`, the name under which the `WebFetch` tool identifies itself from 2.1.83. You can allowlist that traffic through `robots.txt`.